**Q: I kicked off a long task in the Claude desktop app and now I have to leave the office. Am I stuck coming back to that same app to carry on with it?**

Not if your Enterprise organization has the new unified Claude experience turned on for you. Admins see it as Chat and Cowork unified. In that experience, work moves across devices: you can start a task on the Claude desktop app and pick it up on web or mobile. The unified experience covers all three surfaces, and longer tasks run in an isolated cloud environment managed by Anthropic.